A team ships a genealogy research assistant with services in Python, Go and Ruby. Each manages its conversation through the SDK's helper object, and nobody is sure what to pass when Claude stops mid-turn with `stop_reason: "pause_turn"` and the user has said nothing new.

The helper belongs to message threads, a Claude API beta (`message-threads-2026-08-12`) that sends only new messages per turn. To resume a paused response, call its send method with no messages: `send()` in Python, `Send()` in Go and C#, `send_message()` in Ruby.

```python
# thread was created with client.beta.messages.thread(...)
resumed = thread.send()
```

The helper issues a continue request with an empty `messages` list. Should that return a 404 error, it replays the conversation on its own. A filler `user` message is rejected while the turn is paused. Other steps apply when the request enables Resumable Messages (beta).